**Briefing: how platform clients work in the Anthropic TypeScript SDK**

Platform clients are the packages that the anthropic-sdk-typescript repository keeps in `packages/{aws,bedrock,foundry,google-cloud,vertex}-sdk`. The repository's CLAUDE.md sets these rules for them.

**State.** A platform client holds its own state in private fields. Its `withOptions` override carries that state into copies of the client.

**Unserved resources.** When a platform doesn't serve a resource, the client exposes that resource as a getter that throws.

**Credentials.** A platform client rejects any first-party credential option that it doesn't authenticate with. The constructor begins by calling `rejectUnsupportedCredentials`, which comes from `src/internal/utils/values.ts`, and names the options the client accepts. A newly added credential option is therefore rejected until the client opts in. The check applies to `withOptions` as well, since the base `withOptions` runs the constructor again.

**Two specific cases.** `AnthropicAws` takes an `authToken`, which the environment helpers pass, and it signs instead of sending that token. Passing `apiKey: null` to a platform client never reads the platform's key variable.

**Shared internals.** Each `packages/*/src/internal` path is a symlink to `src/internal` at the repository root. For that reason, code in `src/internal/` can't import from `src/resources/` or `src/lib/`, and an import of that kind makes the platform packages fail to build. The hand-written primitives in `src/internal/utils/` are `backoff`, `async-queue`, `promise` and `abort`.